**Review of a Linked billing plan on Claude Platform OAuth**

A developer's plan for Claude Platform OAuth (in beta) contained five statements that needed correction.

*"We'll put the authorization parameters straight into the browser redirect."* Linked billing requires a pushed authorization request (PAR, RFC 9126). The back end sends those parameters to `auth.claude.com` first, gets back a `request_uri`, and uses that value in the redirect.

*"PKCE is optional because we run a back end."* Every authorization request must use PKCE (RFC 7636), and the method must be `S256`.

*"The redirect handler only expects `iss` when something fails."* Under authorization server issuer identification (RFC 9207), `iss` arrives on all redirects to your app. An error redirect carries it together with `error`, `error_description`, and `state`.

*"Errors will be in a proprietary format."* Error responses follow OAuth 2.0 (RFC 6749), the standard that also covers the token endpoint and the authorization code flow. On the redirect, `user_profile_already_linked` is the one nonstandard error. Some endpoint responses, such as those during rate limiting or an outage, arrive in another format that might not be JSON, so handle those by status.

*"Our help text says that administrator means the Admin role."* The term is broader in Claude Platform OAuth. An administrator is a member of a Claude organization who holds either the Admin role or the Billing role. A Claude organization is an organization account with Anthropic, and both your company and each customer linking for billing have one, so the text should say whose organization it means.